A data engineer has written careful notes on cleaning survey exports and saved them as `cleanup-notes.md` in the root of his repository. He wants his Claude Agent SDK agent to treat those notes as a reusable procedure, and he isn't sure what form or location the file needs.

What he wants is an Agent Skill, a packaged capability that Claude invokes when relevant. In the Claude Agent SDK, each skill is a filesystem artifact with a set shape: a file called `SKILL.md` that sits in a directory of its own, following a pattern such as `.claude/skills/<name>/SKILL.md`. For his case, that means creating this file and moving the instructions into it, along with a description:

```text
.claude/skills/survey-cleanup/SKILL.md
```

A second procedure would get a second directory with its own `SKILL.md`.